An on-demand compaction request (Claude API beta `compact-2026-09-04`) asks the server to summarize a conversation. Its `messages` are exactly those of a request that the application already sent. It goes to the conversation's model and uses the conversation's `system`, `tools` and `thinking` settings. Two things are set for the purpose: the `compaction` field, `{"type": "summarize"}`, and a `max_tokens` value with enough room for a summary.